**Runbook: switching an AWS workload to short-lived Claude API tokens**

**Scope.** This runbook is for a service that runs on AWS, calls the Claude API through a Claude Console organization, and currently reads a key from `ANTHROPIC_API_KEY`. The target is Workload Identity Federation (WIF), which lets code on a server, in a cluster, or in CI authenticate with short-lived tokens.

**1. Confirm that the host has an identity provider.** WIF needs a service that issues the workload a signed token stating what it is. Many platforms call this an OIDC token. AWS issues such tokens, as do Google Cloud, Kubernetes, and GitHub Actions. Any part of the system that runs on a host with no such token stays on a Developer API key.

**2. Ask an organization admin to set up federation.** The admin does this in the Claude Console, following the guide for the identity provider.

**3. Remove the variable.** Federation has no effect while `ANTHROPIC_API_KEY` is set, because the Claude SDK and the `ant` CLI use the variable and don't look for WIF or a CLI sign-in. Unset it in every place where the code runs. In a shell, the command is:

```bash
unset ANTHROPIC_API_KEY
```

One leftover definition keeps that environment on the old key, so check each deployment.

**4. Verify.** Ask the CLI which credential it now uses:

```bash
ant auth status
```

If the CLI is still using the key, return to step 3 and find the remaining definition.